Priya builds a dashboard of tool calls split by Office app for her Claude Enterprise organization. Her query joins every span back to the root of its trace just to learn the app and the user, and it is awkward to maintain.

Most of those joins are unnecessary. In Claude for M365 traces sent to a custom OpenTelemetry collector, `agent.query`, `agent.stream`, `agent.tool_execution` and `agent.compaction` each carry `agent.surface`, `agent.vendor` and `session.id`, so each type can be filtered on its own. `agent.surface` is `sheet`, `doc`, `slide` or `mail`, which gives her the split directly.

With a Claude account or Claude for Government sign-in, those four span types also carry `user.email`, `user.bucket`, `user.account_uuid` and `organization.id`.

The `agent.subagent_stream` span carries none of these attributes, so a filter on any of them leaves it out.